**Google Cloud, Anthropic managed: what's the full URL for a Managed Agents session's event stream?**

Send a GET request to this address:

```
https://claude.googleapis.com/v1/projects/$ANTHROPIC_GOOGLE_CLOUD_PROJECT/locations/global/workspaces/$ANTHROPIC_GOOGLE_CLOUD_WORKSPACE_ID/invoke/v1/sessions/$SESSION_ID/events/stream
```

The host is `claude.googleapis.com`, and the path has two halves. The first half says where the request goes: your project after `projects/`, the location `global` after `locations/`, and your workspace id after `workspaces/`. Then comes `/invoke`, and after it the ordinary API path of the beta Stream Events endpoint, `/v1/sessions/{session_id}/events/stream`. That is why `v1` appears twice. The endpoint returns the session's events as server-sent events. Anthropic's example call adds `anthropic-version: 2026-10-21`, `anthropic-beta: managed-agents-2026-04-01` and a Google Cloud access token as the bearer credential.